`clear_at_least` and `exclude_tools` refine a `clear_tool_uses_20250919` edit, the Claude API's tool result clearing strategy. The optional `clear_at_least` takes a `type` and `value` object and makes clearing remove at least that many tokens. `exclude_tools` takes tool names and keeps those tools from being cleared. This Python edit sets a 5,000-token minimum and exempts `web_search`:

```python
{
    "type": "clear_tool_uses_20250919",
    "clear_at_least": {"type": "input_tokens", "value": 5000},
    "exclude_tools": ["web_search"],
}
```

Send it in the `edits` list of `context_management` with the context editing beta `context-management-2025-06-27`.